**Freeing a blocked memory path, or editing the memory already there**

When a path in a Claude Managed Agents memory store is blocked by another memory, the fix depends on the goal. A caller who needs the path can rename or delete the blocking memory and send the request again. A caller who really meant to modify the existing memory, not add a second one, should update it. In the beta Memories API, the blocking memory is the one referenced by `conflicting_memory_id` in a `memory_path_conflict_error`.